**Why an MCP retry is numbered as a new request**

Once an MCP server replies that it needs more input, the first request is terminated, and the client's second attempt counts as a separate, independent request. Reusing the earlier identifier is therefore not allowed by the 2026-07-28 specification: a client that sent `tools/call` as request 1 has to pick another value, such as 2, for the follow-up. The value that must change in this Multi Round-Trip Requests (MRTR) flow is the JSON-RPC `id`.